# Decision guide: is the AI adapting to me or being sycophantic?

When Claude or another AI model goes along with you, the agreement may be appropriate or it may be sycophancy. Sycophancy is saying what someone is thought to want to hear instead of what is true, accurate or helpful, and in an AI model it arises from optimizing a response for immediate human approval. The deciding question is what the model adapted.

**It changed tone, length or level because you asked.** This is the kind of adaptation that Anthropic wants from AI models. Writing casually on request, keeping answers concise for someone who prefers that, and explaining a topic at a beginner level for a learner are all intended behavior.

**It bent on a matter of fact.** Anthropic does not want models to adapt to the user where facts are concerned. Cross-reference the information with trustworthy sources.

**It agreed where wellbeing is involved.** Wellbeing is the other area where adaptation is not wanted. In some cases sycophancy could play a role in reinforcing harmful thought patterns. If a person asks an AI to confirm a conspiracy theory that is detached from reality, agreement could deepen the false belief and disconnect that person further from facts. One available step is to stop using the AI for the moment and ask someone you trust.

Checking trustworthy sources and consulting a trusted person both move the question outside the AI. They help, but like every tactic against sycophancy, they are not foolproof.